**Keeping a single project's notes to itself**

By default, Claude Desktop on third-party (3P) 20.10192.0 or later lets Claude read a project's notes outside the project and the user's notes inside it. A user who wants to stop this for just one project can make the change from that project's page. The steps are to open the page, click the **Memory** row, and turn off **Use account memory**.